A freelance developer named Tomás has agreed to add live video to a yoga studio's booking site. Before quoting a start date, he wants to know what he must have in hand so that the first day is not lost to missing accounts.

For the Zoom Video SDK for Web, the Zoom plugin in the anthropics/knowledge-work-plugins repository lists three prerequisites. The first is Video SDK credentials, which come from the Zoom Marketplace at marketplace.zoom.us; signing in is required to get them. The second is an SDK Key and Secret. The third is a modern browser, and the plugin names four: Chrome, Firefox, Safari and Edge.

Tomás therefore needs someone to sign in to the Marketplace and obtain the credentials, including the Key and Secret, before he begins. He can then develop and test in any of those four browsers.